Meeting state, native callbacks, wrapper events and player actions each belong to a different stage of a Zoom Meeting SDK integration in Unreal. Meeting state comes out of Zoom services. Native callbacks come out of the Meeting SDK Core, while wrapper events come out of the Unreal Wrapper. Player actions run the other way: they feed into Unreal Gameplay/UI. The mapping of signals to stages is part of the reference flow that the partner-built Zoom plugin for Claude (anthropics/knowledge-work-plugins on GitHub) gives in its Unreal Architecture page.